While building a podcast summarizer for macOS 27, a developer finds what looks like a defect in the Swift library that connects the app to Claude. He has patched it in a local copy and wants the fix to reach everyone.

The library is Claude for Foundation Models, the beta Swift package that plugs Claude into Apple's Foundation Models framework. During the beta period, the project is not accepting external pull requests, so submitting the patch that way won't get it merged. Bug reports are welcome, and the channel for them is GitHub issues.

His next step is to open an issue in the tracker of the `ClaudeForFoundationModels` repository at https://github.com/anthropics/ClaudeForFoundationModels and describe the defect there. The same repository holds the package's source and its runnable example.